**Q: How does the campaign brief from Anthropic's Marketing plugin handle who we're talking to and what we say to them?**

A: The brief from the plugin's campaign-plan skill gives each question its own section. Target Audience describes a primary segment and, if applicable, a secondary one. It also covers their pain points and motivations, where they spend time, and their buying stage, which is awareness, consideration, or decision.

Key Messages starts with a core campaign message of one sentence. It adds 3-4 supporting messages tailored to audience pain points, along with variations by channel if different tones are needed. Every message also gets proof points, meaning evidence that supports it.